A high school civics teacher is preparing a unit on how the country is doing. She wants to ask Claude broad questions about the economy and get answers based on government figures.

The USAFacts Government Data Connector fits this need. Listed in the Claude marketplace, it connects Claude to government data that USAFacts organizes and maintains, and it lets a user ask Claude questions about the state of the nation. The listing's tagline is "Give Claude a better source for government data."

The teacher opens the listing at https://claude.com/marketplace/plugins/usafacts-connector and selects "Add to Claude." She then begins a prompt with "use usafacts" and asks her question, for example about unemployment or the national debt.